A reply in an existing Anthropic support conversation moves that conversation back into the support queue with its history intact. Claude and Console users can send the reply in either of two places: in the support messenger, which is the chat window reached through "Get help," or by answering the support email. Chat and email are the same conversation, so both routes have the same effect.